# The organization and the smaller unit: two patterns on Claude Platform

Several October 2026 changes concern the relation between a whole organization and one part of it, such as an agent or a customer. They follow two different patterns.

## Organization rules that reach down to each agent

Admins set web tool rules on the **Capabilities** page of the Claude Console. From October 20, 2026, they could switch web fetch off there, or leave it on and define allowed or blocked domains. The off position shows up differently by product. A Messages API request that includes the web fetch tool fails with a 400 error, whereas a `web_fetch` call in a Claude Managed Agents session hands the agent an error result.

Domain rules combine with the agent's own. Also from October 20, 2026, `web_fetch` in Claude Managed Agents followed the organization's restrictions: every URL, a redirect target included, must clear the organization's list and the `allowed_domains` or `blocked_domains` list on the tool. Web search reached this arrangement earlier. Sessions began to follow **Allow web search** on October 6, 2026 and the web search domain restrictions on October 14, 2026. A result reaches the agent only when the organization's restrictions and the list on its `web_search` tool both allow it. An agent's list therefore cannot admit a domain that the organization excludes.

## Consequences confined to one customer

User profiles, launched on October 20, 2026, narrow scope in another way. A developer uses them to tell Anthropic which end customer each API request is for. On a platform, a gateway, or a service that resells API access, a safety enforcement action can then fall on that one customer instead of the entire organization. The `/v1/user_profiles` endpoints are supported by the SDK and the `ant` CLI.